Claude Managed Agents (beta) has one notable gap in customer-managed encryption key (CMEK) coverage on Claude Platform: vault credential values. These values, for example client secrets and OAuth tokens, are encrypted with Anthropic's key and not the customer's. They are write-only, so a caller can supply them but will never see them returned in an API response.